Planning the inputs for an agent run in Claude Managed Agents (beta) comes down to three questions. Does the agent need uploaded documents or datasets? Up to 999 can be attached to a session. Does it need source code from GitHub? Several repositories can go into the same session. Does it need memory that survives into later sessions? A session can carry up to 8 such stores. The platform calls all of these session resources: file resources, GitHub repositories, and memory stores (`type: "memory_store"`).